### How Claude Code invokes a `policyHelper`

The executable named by `policyHelper`, the Claude Code managed setting for computing policy at startup, is launched with no arguments. Claude Code sets the variable `CLAUDE_CODE_VERSION` in the helper's environment. The helper answers by writing a JSON envelope, the object that wraps its settings, to stdout. Claude Code reads that stdout with a cap of 1 MiB.